A hospital compliance officer keeps a spreadsheet of charts where the coding looks vague, and she checks each one by flipping through a printed code book. She wants a faster way to judge whether the documentation is detailed enough and whether the assigned codes are appropriate.

The ICD-10 connector in Claude fits this work. It gives Claude access to the 2026 ICD-10-CM diagnosis codes and ICD-10-PCS inpatient procedure codes, and one of its use cases is Clinical Documentation Improvement (CDI) and audit, in which CDI specialists and auditors review documentation specificity and code appropriateness.

As an individual user, she opens ICD-10 Codes in the connectors directory and connects it to Claude. On a Team or Enterprise plan, an organization owner adds it for the team under Organization settings > Connectors. She can then ask Claude for code hierarchies, category listings or procedure codes by body system.